**Q: Once I hit Enter on `/ship`, does it wait for me to confirm before committing?**

In a terminal, Claude Code's `/ship` gives you a short window to cancel and then continues automatically. Before the commit, and again before the push, it shows a line that ends in `(esc to cancel)` and says what's about to happen. Press `Esc` within a few seconds to cancel. If you do nothing, `/ship` can go on to commit your work, push your branch, and open the pull request as you.

Canceling before the push leaves any commit that `/ship` already made in place. In the VS Code extension and the Desktop app's Code tab, `/ship` can instead show a card that waits for your answer.